`tool_policies` is an array in each connector returned by List Connectors (`GET /v1/organizations/connectors`, Claude API). It records the most the owner lets members allow for each tool of the connector, a remote MCP server. Every entry holds a `tool_name` and a `max_permission`:

```json
"tool_policies": [
  {
    "max_permission": "allow",
    "tool_name": "tool_name"
  }
]
```

`max_permission` is `allow`, `ask` or `blocked`, and a tool without an entry is unrestricted. The Connectors API is in beta for Claude Enterprise organizations only, not Claude Platform (Claude Console) organizations or those with HIPAA readiness enabled.